A developer at a fitness studio has written code for his own class window and video tiles on Windows, and he wants to know which single setting tells the meeting library that his app will supply the interface.

In the Zoom Meeting SDK for Windows, the setting is an option on the `InitParam` structure, assigned before `InitSDK` is called. The Custom UI Video Rendering example in the Zoom plugin, from Anthropic's knowledge-work-plugins repository, labels the line critical because it is what makes the app run in Custom UI mode, the mode in which the example creates its own Win32 window for the meeting.

```cpp
InitParam initParam;

// CRITICAL: This is what makes it Custom UI mode
initParam.obConfigOpts.optionalFeatures = ENABLE_CUSTOMIZED_UI_FLAG;

SDKError err = InitSDK(initParam);
```

The value `ENABLE_CUSTOMIZED_UI_FLAG` goes into `obConfigOpts.optionalFeatures`, and the filled-in `initParam` is then passed to `InitSDK(initParam)`.